**Same JSON, two different leaf hashes. Did I break my canonicalizer?**

Probably not. In the Access Transparency transparency log (beta), an event with no optional field has identical canonical JSON under leaf versions `0x01` and `0x02`. The entries differ in their first byte, the version, and that byte is hashed. Take this JSON:

```json
{"accessed_at":"2025-07-08T18:39:58Z","accessor_department":"Trust & Safety","actor":{"email_address":null,"type":"anthropic_actor"},"created_at":"2025-07-08T18:40:00Z","id":"activity_01GPXmAhizavrUuoXNn3tzeA","organization_id":"org_015gtSHLz269eTwgrH8NX5yk","organization_uuid":"25f6429a-3293-49bf-afed-cb312911554b","reason_code":"safety_review","resource_details":{"id":"msg_01HXAMPLE12345678","parent":null,"type":"message"},"type":"anthropic_access","workspace_id":"wrkspc_01PaGUP2rbg1XDh7Z9W1CEpd"}
```

Its base64 leaf hash, `SHA-256(0x00 || entry)`, is `6ro7vTcFq+sYDZiiGvZaFetUIoMSLig3DGDrCKK1HFU=` under `0x01` and `1iKC1LbEakcNTfp8OwW4LtItQu4+/K/pzaDDLVIA5XE=` under `0x02`. The inclusion proof needs to match either one. An event served with a string `user_profile_id` is different: rebuild it only as `0x02`.